**One quiet incident, hour by hour: a hypothetical timeline under the On-Call Kit**

This invented sequence applies the lifecycle rules in `ONCALL.md`, the policy template of Anthropic's On-Call Kit, to a CI incident about blocked merges. It assumes the team kept the placeholder periods of 24h and 72h. Throughout, the policy bars Claude from changing the incident's state, and the rules govern only what it reports.

**Hour 0.** An engineer posts "Mitigated?" and the thread falls silent. A question mark is no verdict, so the report stays as it was.

**Hour 10.** A teammate writes "any update?" That message asks rather than informs, and the quiet clock is not reset.

**Hour 26.** The morning sitrep (situation report) runs its zombie sweep, which lists every open incident without an update in 24h and asks people to close it or update it. A "looks stale" nudge would need its one-line evidence, and it is allowed only if the checks can see the incident's real symptom. A healthy proxy would not do, because it covers just the path it measures.

**Hour 50.** Claude re-reads the unchanged status line and sees its own earlier post. Neither counts as activity; if they did, the sweep would keep every zombie alive forever. Suggesting that a stale or closed incident is live again takes evidence newer than the verdict being overturned.

**Past hour 72.** The weekly handoff lists the incident among those quiet for 72h.

**Later.** Someone archives the thread while its text still says active. The policy treats it as resolved, because nobody works an incident in a place that no longer exists.